When a handler for `user-added`, `user-removed` or `user-updated` in the Zoom Video SDK for Web needs details about a person, it reads fields on each array element. The ID is the number `userId`, the name is the string `displayName`, and `avatar` is a string that may be absent. True-or-false flags include `isHost`, `isManager`, `bVideoOn` and `muted`. These fields, among others, make up the `Participant` interface.

```typescript
interface Participant {
  userId: number;
  displayName: string;
  avatar?: string;
  isHost: boolean;
  isManager: boolean;
  bVideoOn: boolean;
  muted: boolean;
  // ... more properties
}
```